Finding where a conversion funnel breaks can be done step by step: check tracking, then traffic, then conversion, then spend, and halt at the first step that is broken rather than guess. This tracking → traffic → conversion → spend sequence is how the Claude marketplace listing describes funnel diagnosis in Adspirer Marketing Analytics & Attribution, the read-only marketing analytics plugin.